"AI Capabilities and Limitations" is a learning path that gives a deeper survey of what generative AI tools can do across modalities and surfaces. It is recommended by the Claude Academy course "Introduction to Claude Cowork" for people who want to continue learning. Its subject is generative AI tools broadly, while "Claude 101", recommended in the same list, covers using Claude across all surfaces.